Rocket Money, the personal finance app behind the Claude-based assistant Rowan, holds a hypothesis about how people will use AI agents. As Aaron Dignan, its VP of Product & AI, stated it in a Q&A with Anthropic, people will eventually hire a handful of specialized agents for the major roles in their life instead of having one agent for everything. He supported it with an analogy: "Even a billionaire wouldn't hire one person to handle their food, their health, their money, and their business."